**Four enterprises and the value they realized from Claude Code**

Four enterprises were the subject of an IDC study of Claude Code, which examined their use of it throughout the software development life cycle and the value they have realized. The study was carried out by IDC with Anthropic as its sponsor. Anthropic passed along the findings on December 3, 2026, in an article titled "Understanding the business value of Claude Code".